`allow_mcp_servers`, when off in a `limited` Claude Managed Agents (beta) environment, brings a host check into play. At session creation, the request is rejected if the host of an MCP server is missing from the environment's `allowed_hosts`. The check runs again whenever a session update changes `mcp_servers`. Off is the default value of the setting.